**Q: Why does Ctrl+R in Claude Code show prompts from my other projects? Can I limit it to the repo I'm in?**

That's the default scope of the Ctrl+R history picker. Claude Code 2.1.129 (May 6, 2026) made the picker default to searching all prompts across all projects, which matched how it had behaved before version 2.1.124. To see less, press Ctrl+S, which narrows the search to the current project or session. In short, Ctrl+R opens the wide search, handy for a prompt you wrote in another repository, and Ctrl+S restricts it to where you're working.